The last time Owen's food-delivery app needed to undo a release, an on-call engineer worked through a long wiki page at midnight and found that two steps were out of date. Now the team is bringing Claude Code into deployments, and Owen wonders what to fix first.

The AI-native SDLC playbook says rollback should be the most rehearsed path in the pipeline. It should be one command that the agent can run, and the team should exercise it regularly in staging. In the playbook's example, it is a `rollback` MCP tool that takes no input and returns the version that is live again.

Rehearsal matters because of what comes later. The playbook's closing the loop play (Stage 6: Maintain) calls this rollback when a control band is breached, so it must be proven before that moment. Owen schedules regular staging rollbacks.